A text-adventure game stores each player's Claude API history. After the studio edited some early story messages, saved games began returning a 400 error saying a thinking block is "bound to a different conversation." The studio prefers not to adopt a beta header, which rules out the `"drop_block"` setting.

Cleaning the history is the alternative. Thinking blocks hold Claude's reasoning, and the error begins with the position of the first one that failed, in the form `messages.{i}.content.{j}`. Starting there:

1. Remove the block that the error names.
2. Remove every `thinking` and `redacted_thinking` block that follows it in the same message.
3. Do the same in all later messages.
4. Retry the request.

The removed blocks must also stay out of subsequent requests, so the game should save the cleaned history over the old one.